**Five mistaken beliefs about Claude API spending**

**"A cheaper attempt means a cheaper result."** Anthropic's coding runs showed otherwise. With `max_tokens` (the output limit per response) set tightly, a large share of attempts were cut off and few of those were solved. Spend per attempt fell, solves fell proportionally, and cost per solved task did not get better.

**"My output token count will carry over to the new model."** On Claude models where thinking is always on, a workload that formerly ran without thinking can be billed for more output tokens. The effort parameter is the main control over thinking spend on those models.

**"Every unattended job can be batched."** Batch processing, the asynchronous mode that discounts every token by 50%, ranks second only to prompt caching among the free levers for unattended agent work. Evaluation runs, backfills and scheduled jobs are the usual examples. Managed Agents sessions, however, cannot use it.

**"The 24-hour batch window is a delivery promise."** Batch results arrive asynchronously within 24 hours, but the window is an expiry and carries no SLA. Requests that a user is waiting for should stay synchronous.

**"Converting an agent to a batch job is a configuration change."** An agent with a tool loop has to be flattened first: its inputs are fetched in advance so that one request can do the work. In the worked example from Anthropic's cookbook this brought cost to roughly half that of the interactive configuration, yet the change altered how the model reasoned, and the pass rate was held less firmly. It is a decision about architecture.